**The prompt-first workflow in five steps**

The prompt-first workflow from Claude Academy's Introduction to Evals course applies when a model misses its accuracy floor, the minimum eval score required before using it. It has five steps:

1. Read the failed cases and find what they share.
2. Choose fixes for the unsupported answers, meaning answers the input document doesn't back up.
3. Write the changes into the prompt.
4. Rerun the same cases on the same models.
5. Check every column of results, then decide on an upgrade.

The upgrade decision comes last.